A user in a Claude Enterprise organization whose request is denied learns both why it happened and what to do next. The why is text that the organization's AI security server put in the verdict's `deny_reason` field. Following it is a standing message written by administrators, or, if they have set none, a built-in default telling the user to contact them. Together these form the blocked-by-policy message of Inference hooks. The organization's Activity Feed holds a record of each such denial.